**Absolute numbers, then relative changes**

Absolute numbers are the raw values of an eval's side-channel metrics, the measurements such as latency, cost and output tokens that are taken alongside quality for a Claude-powered app. They come first in a report, and relative changes follow:

1. "19.8 s/turn, $0.031/call, 480 output tokens"
2. "33% faster than baseline"

These figures are illustrations of the format. The raw value leads because it is what gets felt in production, whereas a lone percentage conceals whether the figure is 2 s or 20 s.